**Matching a five-letter request ID in a chat reply**

Claude Code labels each permission request with five lowercase letters and never uses `l`, an alphabet written `[a-km-z]{5}`. A remote approver answers with a short or long yes or no followed by that ID, as in `yes abcde`, `y abcde`, `no abcde` or `n abcde`. A channel server relaying permissions (research preview, and off for Team and Enterprise until the organization enables channels) can pick out such verdicts with one TypeScript pattern:

```ts
const PERMISSION_REPLY_RE = /^\s*(y|yes|n|no)\s+([a-km-z]{5})\s*$/i
```